**Q: If I set the marketplace allowlist and blocklist in the claude.ai admin console, do they only affect Claude Code, or claude.ai as well?**

Both. Claude Code enforces `strictKnownMarketplaces` and `blockedMarketplaces` in sessions that read server-managed settings. claude.ai also checks the lists when anyone in your organization adds a plugin marketplace from a git repository, either on claude.ai or from the Desktop app's **Customize** or **Plugins** page outside the Code tab. That covers a marketplace a member adds for their own account and one added for the whole organization. claude.ai refuses a repository that the allowlist doesn't allow or that the blocklist names.

There are two gaps: claude.ai doesn't re-check a marketplace that was added before you set the lists, and it doesn't check uploaded plugins.